`anthropic-expire-delete-markers` and `anthropic-abort-incomplete-multipart` are the two bucket-wide entries among eleven lifecycle rules in the Enterprise Frontier Safeguards (EFS) Terraform file for a customer-held Amazon S3 bucket. Both use an empty filter. The second one aborts incomplete uploads 7 days after initiation:

```hcl
rule {
  id     = "anthropic-abort-incomplete-multipart"
  status = "Enabled"
  filter {}
  abort_incomplete_multipart_upload {
    days_after_initiation = 7
  }
}
```

The rules must stay as written. If a required rule is missing or an expiry rule has been added, the bucket fails "Test setup" in the Claude Console or a later check.